**Q: We use GitHub pull requests. Is there an Anthropic feature that reads our PRs and points out bugs directly in the code?**

Yes, Code Review for Claude Code does that. It analyzes a GitHub pull request and leaves its findings as inline comments, placed on the lines of code where it found a problem. The analysis comes from a fleet of specialized agents that look at your changes in the context of the full codebase. They look for logic errors, security vulnerabilities, broken edge cases, and regressions. Code Review is offered on Team and Enterprise plans, and organizations with zero data retention enabled can't use it.